"Proposal & eSign Proposals - Automations.app" is a plugin listed in the Claude marketplace and made by Automations.app. Its listing describes it as a tool for writing business proposals and marketing proposals, drafting contracts and client documents, and getting those documents ready for e-signature. On the signing side, the listing says the plugin plans signature fields and signing order, reviews signed PDFs, and identifies when eIDAS requirements need a closer look.